A freelance developer working for a documentary studio submits long batches of interview audio for transcription. He would like his server to receive notifications about those batches, and he asks where to give the address that should be called.

That address belongs in `WEBHOOK_URL`. The scribe skill of the partner-built Zoom plugin, published in Anthropic's knowledge-work-plugins GitHub repository, describes this variable in its environment-variable reference as a "Public HTTPS callback for batch notifications." A callback here is a URL on his side that receives the notification. The variable is optional.

The value is not issued by anyone else. It should be a public HTTPS endpoint that the developer controls. An address reachable only on his laptop does not meet that description, and neither does a plain HTTP address. He deploys a handler at a public HTTPS address he runs and stores its URL in `WEBHOOK_URL`.